The tasting-note writer at a craft brewery predates the team's other tooling. It builds its Claude API requests by hand with a general-purpose PHP HTTP client and never loads the Anthropic PHP SDK. The developer traces the app with OpenTelemetry and wants the Claude API's spans, its timed records of each request, to join the same trace.

A request sent without the SDK, by raw HTTP or through another client, makes that connection through its headers. While the brewery's own span is active, the developer writes that span's trace context, the data that identifies the trace and span, into the header array:

```php
use OpenTelemetry\API\Trace\Propagation\TraceContextPropagator;

TraceContextPropagator::getInstance()->inject($headers);
```

The HTTP client then sends `$headers` with the Claude API request. The context injected is that of the active span, so the line belongs inside the traced step.